Priya builds a booking site in PHP and has been reading up on how to call Claude from it. She notices a passage in the library's reference material that confused her for an hour, and she wants to tell the maintainers how it could be clearer.

The library she uses is the Anthropic SDK for PHP, maintained in the GitHub repository anthropics/anthropic-sdk-php. Its documentation lives at platform.claude.com/docs/en/api/sdks/php. The repository's CONTRIBUTING.md gives one route for proposing documentation changes: "To suggest changes, open an issue."

So Priya opens an issue, points to the passage at platform.claude.com/docs/en/api/sdks/php, and describes the wording that she thinks would have saved her the hour.